Marta runs treasury operations at a small trading firm and has queued four exchange accounts to connect to Tres Finance in one go. She wants to know whether one bad set of keys will leave her guessing which account failed.

The tres-wallets-upload skill, part of the TRES Finance plugin for Claude Code, covers this at the end of its exchange flow. Claude creates the queued accounts with the `updateBatchInternalAccounts` mutation through the TRES MCP API, in a single batch call where possible. The skill then tells Claude to show success or failure for each account, surface the `issueType` and `errorMessage` for every failure, and offer to retry the failed accounts. Those two fields come back in this part of the response:

```graphql
validationResults {
  iaIdentifier
  validationResult {
    issueType
    errorMessage
  }
}
```

Marta therefore gets a result for each account, a reason for each failure, and an offer to retry the ones that failed.